A system-prompt nudge is an explicit instruction that encourages tool calls, and Claude Sonnet 5 needs one when an application relies on tools while thinking is turned off with `thinking: {type: "disabled"}`. Prompting helps beyond that case as well: whenever more tool use is wanted, the prompt can explain when the tools apply and how to use them properly. An unused web search tool is the typical example, addressed by clearly describing why and how the model should search.